**`thinking.type` set to `enabled` alongside a prefill**

Setting `thinking.type` to `enabled` requests extended thinking in the Messages API. On Claude 4.5 and earlier models, that setting has no effect when the request also carries a prefill, meaning an `assistant` message placed last in `messages` that Claude continues. The combination causes no error. The Claude API treats thinking as off for that request, and the response contains no `thinking` block.